**Q: We've got one critical service where we need to back out instantly, and a separate risky change we'd like to try on a few users first. What would the Kubernetes skill in the enterprise-devops sample plugin suggest?**

The Kubernetes Operations skill, shown in the plugin-dev plugin's advanced plugin example (`anthropics/claude-plugins-official`), has a strategy for each case.

For critical services that need instant rollback, it recommends blue-green deployment, which runs two complete environments. You deploy the new version as green, test it, switch traffic to green and keep blue for quick rollback.

For high-risk changes that need gradual validation, it recommends a canary deployment, which rolls out to a subset of users. You deploy the canary version with 10% of traffic, monitor metrics and errors, increase traffic gradually, and then complete the rollout or roll back.